# How theme sound works in the Claude Desktop app

A Claude Code mod, which is a plugin whose code hooks into Claude Code, can add audio to its theme by passing `sound` to `$.theme.set`. The audio plays in the Code tab of the Claude Desktop app on Claude Code v2.1.329 or later. The terminal, the VS Code extension, and the mobile app play none.

**The user decides.** Theme sound starts off, and the user enables it with the speaker button in the session's title bar. The choice then carries over to other sessions and themes on that device, ending only when the user turns sound off, signs out, or switches accounts. Your theme may therefore be audible the moment it loads, so pick each layer's `gain` (its loudness, from 0 to 1) with that listener in mind.

**The app controls timing.** A mod describes sounds but can't trigger one. The background sound, `ambience`, runs while the session's window has focus. It pauses after 10 minutes with no input and returns at the next input. The short event sounds, called cues, each have a fixed moment:

- `cues.send`: the user sends a message
- `cues.tool`: Claude starts a tool call
- `cues.compact`: the conversation is compacted
- `cues.done`: Claude finishes a turn, unless the user stopped it or queued another message
- `cues.ask`: a permission prompt or a question appears
- `cues.error`: a turn ends in an error
- `cues.click`: the user clicks background that no message, control, or panel covers

**One cue doubles as a preview.** Turning sound on or picking a volume plays a single cue. The app takes the first one the theme defines from the order `send`, `done`, `tool`, `compact`, `ask`, `error`.